Three handlers surround the Claude API call in a fishing-charter site's Ruby code, which drafts trip reports. The general one was written first and the "slow down" handler was added below it, where it never runs.

Handlers for Anthropic SDK calls go from the most specific subclass to the base class, because a base class placed early also catches its subclasses:

```ruby
begin
  # Claude API call
rescue Anthropic::Errors::NotFoundError   # 404
  # ...
rescue Anthropic::Errors::RateLimitError  # 429
  # ...
rescue Anthropic::Errors::APIStatusError  # base class, last
  # ...
end
```

Python, TypeScript, Java, C# and PHP code follows the same specific-to-base chain with each SDK's own class names. The Go and Rust SDKs are the exceptions. If the charter site added a Go service, it would receive one `*anthropic.Error` for every non-2xx response, unwrap it with `errors.As` and switch on `StatusCode`.